**Q: Honestly, can a couple of prompt lines really move an eval score much? I'd like numbers.**

Claude Academy's Introduction to Evals course recorded a demo in August 2026 with a 50-case report-extraction eval for Meridian, a fictional consultancy that required 90% before using a model (its accuracy floor). Two prompt changes were made: stating when `null` is the right answer, and asking for the supporting quote first. Claude Haiku 4.5 scored as follows:

| Prompt | Typical | Multi-project | Missing risk | Overall |
|---|---|---|---|---|
| Old | 90% | 100% | 50% | 84% |
| New | 100% | 100% | 100% | 100% |

Missing-risk cases are reports with no risk section. The new prompt carried Haiku 4.5 past the floor. Results will differ on newer models.